**PostToolUse hook input in Claude Code**

The JSON input to a Claude Code `PostToolUse` hook carries `tool_input`, the arguments sent to the tool, and `tool_response`, the result it returned. Both schemas depend on the tool. For a failed call, `tool_response` is the error text as a string, and an MCP tool's input adds the `mcp_server` object. A `Write` call produces input like this:

```json
{
  "session_id": "abc123",
  "transcript_path": "/Users/.../.claude/projects/.../00893aaf-19fa-41d2-8238-13269b9b3ca0.jsonl",
  "cwd": "/Users/...",
  "permission_mode": "default",
  "hook_event_name": "PostToolUse",
  "tool_name": "Write",
  "tool_input": {
    "file_path": "/path/to/file.txt",
    "content": "file content"
  },
  "tool_response": {
    "filePath": "/path/to/file.txt",
    "type": "create"
  },
  "tool_use_id": "toolu_01ABC123...",
  "duration_ms": 12
}
```